The variable `ANTHROPIC_API_KEY` is read automatically by two tools that call the Claude API: the Anthropic SDK and `ant`, the API's command-line tool. Its value is a Claude API key, a string that starts with `sk-ant-`. A developer sets it like this:

```bash
export ANTHROPIC_API_KEY="sk-ant-..."
```

That line applies to the current shell session only, so setting the key for every new shell, or on Windows, is a separate step.